**`allowManagedHooksOnly` and `allowedHttpHookUrls` in Claude Code**

`allowManagedHooksOnly` and `allowedHttpHookUrls` are the managed settings that restrict hooks in Claude Code, since hooks can carry session content off a machine. The two keys do different work. `allowManagedHooksOnly` decides which hooks run. Entries in `allowedHttpHookUrls` merge across settings files, so a developer can add URLs even when the managed list is empty. Hook activity appears in the OpenTelemetry events `hook_registered`, `hook_execution_start` and `hook_execution_complete`.